**Q: Is this a bug? I asked about the weather in Paris and Rome, and one Claude API response came back with two `get_weather` calls in it.**

That's intended. By default, one Claude API response can request several tool calls, so two lookups arriving together is normal. If you want Claude held to one tool per response at most, add a flag inside `tool_choice`, the request field that controls when tools are used:

```json
"tool_choice": {"type": "auto", "disable_parallel_tool_use": true}
```

Every `tool_choice` value can carry `disable_parallel_tool_use`. The forced types `any` and `tool` still return a 400 on Claude Fable 5.1 and 5.2, Claude Mythos 5.1 and 5.2, Claude Opus 5.5 and 5.6, and Claude Sonnet 5.5 and 5.6, so pair the flag with `auto` on those models.